Two engineers have spent thirty replies in a Slack thread arguing about why a nightly job keeps failing. Marcus wants an outside summary, and his instinct is to copy every message into a fresh post so the assistant has the background.

The copying is unnecessary with Claude Tag, Claude working in the team's Slack workspace. Claude reads the messages in the thread where it is mentioned, and a mention partway through also hands it the thread's root message and the earlier replies for context. Provided Claude has been added to the channel, Marcus can reply in the existing thread:

```text
@Claude summarize the theories in this thread about the nightly job and list what is still untested.
```

Claude works on the task in that same thread and posts the result there, where both engineers can see it and reply to steer it.